# Design note: context and audience in Claude Tag's `!fork` command

The `!fork` command in Claude Tag (Claude in Slack) continues a thread's conversation in a new thread, either in the same channel or in another one. Several of its behaviors concern what travels with the conversation and who gets to see it.

**Context goes along.** A forked thread begins with the original thread as its background. People in the new thread can get on with the work, and nobody needs to restate what was already discussed.

**Only public threads can be the starting point.** The command works from threads in public channels and nowhere else. A thread in a private channel, a direct message (DM), or a group DM can't be forked, because forking would carry that conversation to a different audience.

**The original thread keeps a trail.** After a successful fork, Claude posts a reply in the thread where the command was run, with a link to the new thread. Someone who was reading along doesn't have to guess where the discussion moved.

**Failure stays private.** If Claude is unable to set the fork up, it posts nothing in either channel. The only output is a note that the person who asked for the fork can see and other people can't.

| Outcome | Original thread | New thread | Note to the requester |
| :- | :- | :- | :- |
| Fork succeeds | Reply linking to the new thread | Starts with the original as background | Not the failure note |
| Fork can't be set up | Nothing posted | Nothing posted | Visible to that person only |